**Why an MCP server returns 401 for a bad token**

An expired or invalid access token sent to a Model Context Protocol (MCP) server has to produce an HTTP 401 response, and any validation failure is handled by the rules of OAuth 2.1 Section 5.3. One required check concerns the audience, meaning the party a token was issued for: per RFC 8707 Section 2, that party has to be this specific server. These obligations, together with validation per OAuth 2.1 Section 5.2, belong to the role that MCP authorization (version 2026-07-28, HTTP-based transports) gives a protected server: OAuth 2.1 resource server.